An access bundle in Claude Tag, which is Claude working in a team's Slack channels, opens to a page with three parts. `What's in it` lists the connections (shown as connectors), repositories, domains, and plugins that the bundle carries, each one added with `Add`. `Where it applies` shows every place the bundle reaches. `Instructions` holds text that rides along wherever the bundle applies. Before editing a shared bundle, read `Where it applies`.